`diagnostics` is the name under which cache diagnostics appear in the Anthropic Go SDK. Version 1.76.0, released on 2026-09-28, made cache diagnostics generally available (GA), with `diagnostics` present in two places: on `Message` and on `MessageCreateParams`. That version is the one that marked the feature as GA in Go.